A support lead at a used-car marketplace wants to reread a six-week-old conversation record in the bucket that holds Claude's safety data, along with the reply her team filed about that case. The developer she asks needs to know what can still be there.

With customer-owned storage, part of Enterprise Frontier Safeguards (EFS, in beta) on Claude Platform, the setup file's lifecycle rules treat the two files differently. Transcripts and Safety Case summaries expire after 28 days, and their earlier versions are deleted 3 days later, so the six-week-old Transcript is past both limits.

Other Safety Case files, the team's responses included, expire after 2,555 days (about 7 years). Each earlier version of those files is kept for the same number of days after it stops being current. The team's response is well within that period.